Who determines the amount of thinking a Claude model does? If the model makes the decision and the developer only steers it with the effort parameter, the mode is called adaptive thinking, as on Claude Mythos 5. If the developer sets it manually with `budget_tokens`, as on earlier Claude models, the mode goes by the name extended thinking.